To let a tutoring agent pick up yesterday's lesson, Olu has been pasting the old conversation into each new prompt. The transcripts already sit in Postgres, saved through `PostgresSessionStore`, the reference session store adapter for the Claude Agent SDK for Python, so the pasting is unnecessary.

Resuming takes two options on `ClaudeAgentOptions`. The `session_store` option points at the store, and `resume` names the earlier session ID:

```python
import asyncpg
from claude_agent_sdk import ClaudeAgentOptions, query

from postgres_session_store import PostgresSessionStore

pool = await asyncpg.create_pool("postgresql://...")
store = PostgresSessionStore(pool=pool)

async for message in query(
    prompt="Continue where we left off",
    options=ClaudeAgentOptions(
        session_store=store,
        resume="previous-session-id",
    ),
):
    ...
```

Olu replaces `previous-session-id` with the ID of yesterday's session. The adapter is reference code that he copied into his project and is not part of the packaged SDK.